An AI practice tool often has a single real opportunity to make a first impression on a team. "If the experience feels artificial or unhelpful, users quickly lose trust and are unlikely to come back." That warning comes from Derek Sessions, the CTO of Yoodli, a company that builds AI sales roleplays on Claude, speaking about the standard that any AI alternative to manager-led practice had to meet.